No rollback happens until the on-call engineer says yes in the alert's thread. After that approval, the rollback step from the runbook is executed through the deploy connection of the channel, and a confirmation of the recovery follows. Claude Tag works this way when it handles on-call alerts, and the team's standing instruction should state that Claude waits for a person's approval. Admin-granted permissions in the channel decide whether Claude executes the step or only writes it out.